Switching an application from Claude Sonnet 5 to Claude Sonnet 5.5 leaves its system prompt text about children's medicine doses unchanged, while moving on to Claude Sonnet 5.6 means swapping it. Claude Sonnet 5.6, Claude Haiku 5.5, Claude Sonnet 4.6, and Claude Haiku 4.5 each come with individual wording from Anthropic. Claude Sonnet 5 and 5.5, Claude Opus 4.6, 4.7, 4.8, 5 and 5.5, and Claude Fable 5 and 5.1 all use identical text, which is the shared multi-model version of the `<medical_guidance>` medication dosing block.